A community theater's box-office agent checks seats with one tool and texts patrons with another. Testing on Claude Opus 5.6 turns up two bugs. A manager's decision to hold row A, inserted just after a seat lookup, is sometimes ignored. And the logger crashes after a text goes out.

Both come from the moment right after tool results. In a system message placed there, Claude Opus 5.6 might ignore text such as a decision or a handoff note, so the message should open with a line that introduces the text:

```text
The following is a decision from the box-office manager.
Hold row A for the cast's families.
```

The crash occurs because the model already answered through the texting tool. Its response to that tool result might have no `text` block, so the logger must check that the block exists before reading it.